To fetch forecasts for vineyards, a farm-advisory agent calls a weather provider's plain HTTP API, which is not an MCP server. So far the developer has routed those calls through a little relay that he runs himself, and the relay adds the API key to each request before forwarding it.

Claude Managed Agents (beta) can do that step. A vault, which holds secrets that Anthropic manages on the developer's behalf, accepts `environment_variable` credentials alongside MCP credentials. An `environment_variable` credential is substituted into outbound requests at egress, meaning at the point where the request leaves for the outside service. He stores the weather key as such a credential with `POST /v1/vaults/{vault_id}/credentials` and attaches the vault to the session with `vault_ids`. Direct HTTP calls to vault endpoints carry the `anthropic-beta: managed-agents-2026-04-01` header.